**Choosing a credential when setting up the Claude Code GitHub Action by hand**

How a person authenticates decides which secret goes into the repository. Someone with a Claude API key, obtained from the Claude Console (platform.claude.com), saves it under the name `ANTHROPIC_API_KEY`. Someone who wants workflow runs to authenticate with a Claude subscription (Pro, Max, Ultra, Team, or Enterprise) saves an OAuth token as `CLAUDE_CODE_OAUTH_TOKEN`. Manual setup of the Claude Code GitHub Action calls for one of these two secrets, not both.